A developer tools company offers two agents: one makes quick single-file fixes with a consultation or two, and the other carries out long framework upgrades with many check-ins. An engineer proposes switching on caching for the planning model everywhere. Both agents use the advisor tool (beta, type `advisor_20260301`) on the Claude Messages API, in which an executor model consults a higher-intelligence advisor model mid-generation.

For cost control, the advisor tool's `caching` option should be enabled only in conversations expected to include three or more advisor calls. The upgrade agent, which consults repeatedly, meets that threshold and is a fit for `caching`. The quick-fix agent, with one or two calls, should leave it off. The decision rests on the number of advisor calls expected in a conversation, so the company can configure the two agents differently.